# Risk register: exposure that remains under a Claude Enterprise IP allowlist

A Claude Enterprise IP allowlist admits access to covered apps only from specified IP ranges. Those apps are Claude in a browser, the desktop and mobile apps, Claude Code when users sign in with their Claude account, Claude in Chrome, the Office add-ins, Cowork, and Remote Tools, including their connectors and artifacts. The entries below record what is left once the list is on.

| ID | Remaining risk | Detail |
|---|---|---|
| R1 | Products outside the list | Claude Design, Claude in Slack, and Claude Academy aren't covered. |
| R2 | Externally shared artifacts | An artifact that a user shared outside the organization is the exception to artifact coverage. |
| R3 | Chat work in progress | If Claude is working on a task in a chat when the user is blocked, the task can go on for up to 24 hours. The user can't open or control that chat from outside the list. |
| R4 | Cloud scheduled tasks | In Cowork, the unified Claude experience, and Claude Code, a blocked user's scheduled tasks keep starting runs with no time limit. The user can't open or change them in the Claude apps from outside the list. |
| R5 | Long-lived admin credential | An Enterprise Admin API key never expires, and the allowlist governs where a key works, not its lifetime. |
| R6 | Key scope | The Admin API and the Compliance API are covered with a key that covers only this organization. |
| R7 | Beta status | Settings and behavior can change during the beta, so this register needs periodic review. The feature is available under the organization's agreement with Anthropic, such as the Commercial Terms of Service and the Service Specific Terms. |